An after-school tutoring coordinator, Dev, wants charts from the Claude app, but his figures are scattered between emails and a notebook. He has started typing a few totals into the chat and wonders what shape the data should take.

For visualizing program data, Claude works from an uploaded XLSX or CSV file with a column for each metric that the organization tracks. Dev's file should include three kinds of information:

- time periods, such as quarters, months or years
- program names, such as each of his tutoring tracks
- the specific measurements that matter to his stakeholders, such as enrollment, completion rates or satisfaction scores

Collecting the full record is worth his afternoon, because the more complete the data, the richer Claude's analysis and visualizations. From that file Claude can identify patterns, calculate key metrics and chart the most important outcomes.